`agent-builder.yml` in Anthropic's archived riv2025-long-horizon-coding-agent-demo is fixed, per the repository's LEARNINGS.md, by moving deployment-specific values into GitHub Actions repository variables. `AGENTCORE_AGENT_ID` moves to Settings → Variables → Actions and is referenced as `${{ vars.AGENTCORE_AGENT_ID }}`. The line `AWS_REGION: us-east-1` becomes `AWS_REGION: ${{ vars.AWS_REGION }}`, and `--region us-east-1` becomes `--region ${{ vars.AWS_REGION }}` (or `${{ env.AWS_REGION }}`). The hardcoded ARN on the `invoke_agent.py` call is replaced with:

```bash
--agent-arn "arn:aws:bedrock-agentcore:${{ vars.AWS_REGION }}:${AWS_ACCOUNT_ID}:runtime/${{ vars.AGENTCORE_AGENT_ID }}"
```